The **Stop** button in the Claude Code VS Code extension stops Claude's response. It takes the place of the send arrow in the prompt box, the input area at the bottom of the chat panel, under two conditions: Claude is working, and the prompt box is empty. Work that Claude started in the background can keep running after you click **Stop**.